A product manager has a long list of API endpoints to deliver and wants a real-world reference for how an AI coding tool changes both the schedule and the developers' role.

Money Forward's Public API Initiative supplies one. According to Anthropic's case study on the Japanese financial software company, API endpoint implementation dropped from 2 days to 5 hours with Claude Code. The case study describes this as a 70% reduction. Claude Code generated approximately 80% of the implementation code.

Developers' work changed as well. They shifted from writing code to directing it: planning architecture, reviewing output and making the judgment calls that matter. The figures describe that one initiative at Money Forward, and they came with people still handling design and review.